A tabletop publisher translates rulebooks with Claude Haiku 5.5 through a cloud platform and plans to try a stronger model on the trickiest chapters. Before the switch, its developer has one thing to verify: how long the chosen model requires data to be kept.

Claude Opus 5.6 and Claude Fable 5.2 require 30-day data retention. Claude Sonnet 5.6, Claude Haiku 5.5, Claude Opus 5.5, Claude Sonnet 5.5 and Claude Haiku 4.5 don't carry that requirement. Some organizations qualify to use Opus 5.6 and Fable 5.2 with zero data retention (ZDR) instead. Anyone who has a ZDR arrangement or uses a cloud platform, as this publisher does, should check the model-specific data retention requirements first. When a configuration doesn't meet them, the Claude API returns a 400 error, so a request that worked on Haiku 5.5 could fail after only the model changes.